Omar spent an afternoon watching his agent "send" sales notes through a stand-in tool, tuning when and how it made each call. Pleased with the result, he now wants the same setup to run every morning at six without him.

That won't work, according to Anthropic's launch-your-agent skill, a Claude Code skill for Claude Managed Agents. Omar used its custom-tool mock: a `custom` tool whose calls surface as `requires_action` and are answered in-session with a stubbed `user.custom_tool_result`. The skill says this style is good for shaping tool-call behaviour while the founder watches. It is not suitable for unattended schedules, because every call blocks until something answers it, and at six in the morning nobody is there to answer.

For a scheduled run before the real connector exists, the skill's default is the outbox mock, which writes payloads to files and works unattended and on deployments.